**New to operating self-hosted Claude Managed Agents. How do I issue another key for an environment that already exists?**

Use `mint-key` from `cma-server-admin`, the admin CLI at the top of the release archive. Pass the environment's ID to `-env`, and have the server API key in `ANTHROPIC_API_KEY`:

```bash
echo "$ANTHROPIC_API_KEY" | ./cma-server-admin mint-key \
  -base-url http://127.0.0.1:8400 -env env_01595EKxaaTTGwwY3kyXdtbs -key-file -
```

Swap in your own environment ID. The command prints the new environment key, and it writes the key's ID and expiry to standard error. The local address needs a running port-forward to the server. If you reach the server at a different address, pass that as `-base-url` instead.